**Same grade panel for train and test cases?**

*Experienced with evals, building an extra results page next to `report.html` for a Claude API hillclimb. One template renders the grade plus the judge's reasoning for every case. Good enough?*

The template needs a branch on the split. For cases outside the test split, you have it right: wherever a grade appears, the grader's reasoning sits beside it. For test-split cases, the held-out ones, the judge explanation is never quoted or embedded. Render a link to its file in that spot. The session proposing the hillclimb's changes must not see held-out content, and it reads whatever the page embeds when it opens the page to check it. `_state.json` records the split your script can branch on.